Keeping every engineer and every agent aligned across sessions and codebases is the stated purpose of the persistent records in CodeRabbit, according to the product's Claude Marketplace listing. What gets recorded is a team's decisions, its conventions and the intent behind earlier pull requests. The listing for CodeRabbit, a Claude-powered code review platform, puts this capability under the heading "Build shared team context."